Henrik inherited a warehouse inventory agent along with its container of memories, whose explanatory blurb still talks about a pilot project that ended last year. He wants the blurb removed for now and rewritten once the team agrees on the wording.

Both steps use the `description` body parameter of the beta Update a Memory Store endpoint for Claude Managed Agents on Amazon Bedrock, `POST /anthropic/v1/memory_stores/{memory_store_id}`. The parameter is optional and accepts a string or null. Passing an empty string clears the existing description:

```json
{"description": ""}
```

Later, Henrik sends the agreed text, which can be up to 1,024 characters long:

```json
{"description": "Shelf layouts and reorder habits for the north warehouse."}
```

Either request fails with HTTP status 400 if the memory store is archived.